ArchiveEnvironment puts a Claude Managed Agents (beta) environment into a read-only state.

```
POST /v1/environments/{environment_id}/archive
```

Sessions that already exist continue, but new sessions cannot reference the archived environment. No unarchive operation exists, which makes archived the terminal state. The method is `client.beta.environments.archive` in the Python and TypeScript SDKs and `client.Beta.Environments.Archive` in Go.